**Paying less without losing accuracy**

The developer of a market-briefing tool runs Claude Fable 5 with its settings untouched. Customers like the reports, margins are thin, and he has promised his team that savings will not make the answers worse.

The setting to test on Claude Platform is effort, a per-request level that trades cost against intelligence. In Anthropic's measurements with Claude Fable 5 on WideSearch, DeepWideSearch, BrowseComp and GDPval, `medium` effort matched the default effort's accuracy at about 70% to 87% of its cost. The default bought nothing measurable over `medium` on any of the four benchmarks.

If the same range held for his workload, briefings costing $100 at the default would cost about $70 to $87. He should rerun a set of past briefings at `medium` and grade them against the default's output before switching, since many benchmarks are public and his tasks may differ.